**Subagent IDs need to be allowed too**

Suppose an agent in self-hosted Claude Managed Agents has a subagent that calls a ticketing MCP server with the scope `tickets:read`. Allowing the parent agent's ID alone does not complete the setup: the developer has the authorization server admit both IDs, for this MCP server and this scope. Every subagent calling the MCP server is treated the same way. This is the second of the developer's steps for workload authorization grants (beta).